**Breaking change in a minor version, no internals involved**

*Anthropic C# SDK. I don't touch library internals. Can a minor release still be incompatible with my code?*

It can, though the odds are low. Internals are only one of two exceptions that the `Anthropic` NuGet package makes to SemVer, the versioning scheme that normally reserves breaking changes for major releases. The other exception covers backward-incompatible changes that aren't expected to impact the vast majority of users in practice, and these may also be released as minor versions. The test is expected real-world impact across the SDK's users. Most applications should therefore notice nothing, while a project with an unusual usage pattern could fall in the small affected group. Running your test suite after a minor upgrade is a sensible check.